For a team demo at a climbing-gym membership startup, a developer has built a job that cryptographically checks Anthropic's record of access events. Her draft slide is titled "Certified audit trail."

That title claims more than the feature offers. The job uses the Access Transparency transparency log on Claude Platform, a beta, append-only signed record read through the Compliance API and available to eligible customers as part of Access Transparency. Anthropic provides this log for the customer's information. It has been neither designed nor certified to satisfy any security, privacy, or regulatory requirement, and deciding whether it fits a customer's own obligations is the customer's responsibility.

An accurate slide describes what the job verifies: no Access Transparency event was removed or altered after it was committed to the organization's log. The word "certified" should come off.